**New here. How does my code prove who it is to Claude Platform, both on my laptop and later in CI?**

The ways to authenticate include CLI sign-in, Workload Identity Federation, App Attest and API keys.

On your laptop, signing in with the `ant` CLI is recommended for local development:

```bash
ant auth login
```

After that, the SDK and the CLI use your credentials automatically unless `ANTHROPIC_API_KEY` is set.

For code that runs in CI or on a server with an identity provider, set up Workload Identity Federation instead.

If you go with an API key, export it, and the SDK and the CLI read it automatically:

```bash
export ANTHROPIC_API_KEY="sk-ant-..."
```

The Authentication page compares all four methods, App Attest included: https://platform.claude.com/docs/en/manage-claude/authentication